# Agent proxy credentials in the Compliance API activity feed

Claude Code sessions can send requests to approved external services through the agent proxy, which injects secrets into those requests. The secrets are held in agent proxy credentials, and every credential belongs to an agent proxy profile. The Compliance API endpoint `GET /v1/compliance/activities` reports the life of a credential through four activity types:

| Activity type | What happened to the credential |
|---|---|
| `ccr_agent_proxy_credential_created` | It was created |
| `ccr_agent_proxy_credential_updated` | Its settings changed |
| `ccr_agent_proxy_credential_rotated` | Its secret material was replaced |
| `ccr_agent_proxy_credential_deleted` | It was deleted |

None of these audit events contains the secret. They carry credential names and settings only.

A credential first appears in a `CcrAgentProxyCredentialCreated` object. That object identifies the new credential by `credential_id` (for example `apc_01HX...`), gives its kind in `credential_type` (examples are `bearer`, `basic`, `github_app` and `mtls`), and includes its `display_name` and the `profile_id` of its profile.

At the other end, `ccr_agent_proxy_credential_deleted` means that the secret material has been removed, so no host can receive it any longer. The event names the deleted `credential_id` and also the `profile_id` it belonged to, such as `capp_01HX...`. The profile ID is included so that a reader can match the deletion to the profile's other audit events once the credential row no longer exists.

Destinations are a neighboring agent proxy object with their own creation event, `ccr_agent_proxy_destination_created` (`CcrAgentProxyDestinationCreated`). A destination is a server that a rule can send a session's allowed outbound requests to, in place of the host that each request names.